A freelance developer, Tomasz, built an agent for a client on a LangChain 0.0.3xx release. After opening newer examples, he finds that the setup code looks little like his own, and he wonders whether he has misread them.

He has not. The Claude Cookbook tutorial "Claude RAG agents with LangChain v1", published on March 14, 2024, explained that LangChain v1, meaning the 0.1.x versions, changed the preferred way of doing many things compared with 0.0.3xx, and that agents were very much among them. Initializing and using agents became generally clearer. Many abstractions remained, but developers could work closer to the agent logic itself and were encouraged to. The tutorial warned that this can confuse people at first, though the new logic can be much clearer once understood. For a worked Python example, Tomasz can follow its retrieval agent, which uses Claude on `langchain==0.1.11`.